`anthropic_beta_memory_stores` is a data source in the Anthropic Terraform provider (`anthropics/anthropic`), which is in public beta. It lists memory stores, which hold memories and can be attached to an agent's session. The results arrive in the read-only `items` attribute, a list in which each object carries `id`, `name`, `description`, `metadata`, `created_at`, `updated_at` and `archived_at`.

```hcl
data "anthropic_beta_memory_stores" "all" {}

output "stores" {
  value = data.anthropic_beta_memory_stores.all.items
}
```